**Worked Example: From a Technology Filter to Tracked Replies with Apollo.io in Claude**

Suppose a sales representative wants to reach senior staff at companies that run a particular technology. The Apollo.io connector for Claude covers each stage of that job, as follows.

**Step 1: Find the companies.** The representative names the technology, and the connector finds companies using it together with the senior people employed there. Apollo's database can also be searched for companies by industry, size, funding, hiring, and headcount growth, in addition to technology stack.

**Step 2: Save the results.** The chosen people are saved as contacts and the chosen companies as accounts. Both can be organized in lists.

**Step 3: Get contact details.** Enriching the people, which means adding details about them, supplies work emails. Phone numbers come where available, and revealing them uses additional credits, so the representative decides whether numbers are needed.

**Step 4: Prepare the outreach.** A sequence is a series of outreach emails sent in steps. The connector drafts a personalized, multi-step email sequence and creates it in Apollo, where it is there for the representative's review.

**Step 5: Use an existing sequence if one fits.** When a suitable sequence already exists in Apollo, the connector can add the contacts to it. This happens with the representative's confirmation.

**Step 6: Check the results.** Afterward, the representative asks how a sequence is performing. The connector tracks sent emails, opens, and replies, broken out by sequence.